"What problem were you trying to solve?" opens the interview after both won and lost deals. A lost prospect is then asked what they picked and why, where the product fell short, what the company could have done differently, and whether they would reconsider in future and on what conditions. A won customer is asked which alternatives they evaluated, exposing the competitive set, why they chose the company, what nearly sent them elsewhere, and what it would need to lose for them to reconsider. These are the win/loss interview questions in the competitive-brief skill of Anthropic's product-management plugin.